Suppose a developer calls the Claude API directly and needs to debug both a slow Messages API request and a failed Managed Agents session. Both kinds of work can be viewed as traces in an existing observability platform, whichever Claude model handled them. This is possible because OpenTelemetry tracing, built on the vendor-neutral OpenTelemetry standard, is available on the Claude API for the Messages API and for Managed Agents.